A wet-lab immunologist, new to computational work, is uneasy about software doing things on his laptop that he never agreed to. Claude Science puts two checkpoints in front of him.

The first is the plan. Claude Science drafts each task as a step-by-step plan and waits for approval before executing. The plan stays visible as a checklist, and he can edit it or scope it down while work runs.

The second is the approval card. Whenever an agent needs to reach a new website, open a folder or run code, the same card appears with three ways to allow it: once, for this project, or always. He might allow his data folder for this project and a website only once. If he changes his mind, every decision can be reviewed or revoked from a single permissions screen.